**Q: We don't run NetSuite or Infor, and one of our older systems can't connect to anything. I assume Claude for Manufacturing won't work for us?**

A: That assumption is mistaken. The Claude for Manufacturing plugin reaches plant data in three ways. Microsoft 365, Oracle NetSuite, Infor M3 and Autodesk Fusion work with it once they are connected. Any other system connects through custom-connector, one of the plugin's skills. When a system has no connector at all, the plugin runs on scheduled file exports from that system instead. Your other systems would go through custom-connector, and the older one could be covered by scheduled exports.